Counting a request's tokens or submitting it in a batch does not get around a Claude model's refusal to force tool calls. If the request targets a model with that restriction, for instance Claude Fable 5.1 or Claude Opus 5.6, and carries a `tool_choice` of type `tool` or `any`, the 400 error still appears. Code that moves to such a model therefore has to drop those values from its `count_tokens` calls and its Batches requests as well.